**INC-2016.md in anthropics/oncall-kit**

INC-2016.md is a test fixture in the anthropics/oncall-kit GitHub repository, stored at `test-fixtures/corpus/threads/INC-2016.md` among the kit's fictional incident threads. Its heading reads "INC-2016 — 2026-05-30 (FICTIONAL — test fixture)". The made-up thread opens with alerts-bot reporting `mq-stall` firing at 22:24. Priya Shah picks it up, looks at the `mq.depth` panel and the coordinator logs, and checks the releases feed for a deploy in the window. She gives the root cause as "coordinator deploy left stale lease; queue frozen", clears the lease, and resolves the incident at +27m with metrics back to baseline.